**Q: I already trusted `/home/you/project` in one WSL distro. Why is Claude Code Desktop showing the trust prompt again when I open the same path in my second distro? I assumed trust followed the path.**

Trust doesn't follow the path alone. For WSL sessions in Claude Code Desktop on Windows, which are Code tab sessions running inside a WSL 2 distribution, you grant trust per distribution and folder. The workspace trust dialog appears on the first session in a folder. Approving it in one distribution doesn't make that folder trusted in a different distribution, and it doesn't make the same path trusted on Windows either. The second prompt is normal, so grant trust again for the folder in your second distribution.